**What tool use adds to the Messages API**

Tool use with Claude extends a Messages API integration beyond prompts and replies. The developer gives Claude tools, and those tools are for calling external services and APIs. This happens from within the Messages API, the interface that offers direct model prompting access and suits custom agent loops and fine-grained control.